**Q: `client_tool_results` comes back null for an agent in `anthropic_beta_agents`. That means links returned by custom tools are blocked, right?**

No, null means the opposite. In the `anthropic_beta_agents` data source of the Anthropic Terraform provider, `client_tool_results` says which custom tools' results contribute URLs that the `web_fetch` tool may fetch. The attribute is null when it has not been set, and an unset value allows every custom tool's results. An agent showing null there therefore has no custom tool filtered out by this setting. The attribute is read-only, and its full schema path is:

```
items.tools.agent_toolset_20260401.configs.web_fetch.url_sources.client_tool_results
```